**Alexa+ and Claude: what's the access path?**

Amazon Bedrock. In its announcement that Claude models are helping power Alexa+, Anthropic stated it in one line: "Alexa+ accesses Claude through Amazon Bedrock." Bedrock is therefore the service that Alexa+ goes through when it uses Claude, Anthropic's family of AI models. The Alexa+ collaboration is, in Anthropic's description, part of its ongoing partnership with Amazon to bring advanced AI technology to businesses and consumers worldwide, and teams from the two companies worked closely on it throughout the year leading up to the announcement.